The IT lead at an architecture firm wants Claude to query the firm's project-tracking API from Slack. Colleagues disagree on scope: one wants it only in two project channels, another everywhere. He plans to connect first and think about scope later.

With federated agent access in Claude Tag, where Claude proves its identity to the firm's systems with a short-lived signed token, that decision belongs among the preparations. Before setting up the connection, he should know whether Claude should use it in particular channels, in particular workspaces, or in all of Slack. The reason is that each connection sits in a bundle, and the connection applies wherever that bundle applies.

Limits exist for channels with guests and for Slack Connect channels, and the connection applies only within those limits, so he should check them for any such channel on his list.